A spreadsheet-analysis product has a status line that should tell users what Claude is doing. The developer wired it to the streamed reasoning events, but depending on a setting he sees paragraphs, short labels, or nothing.

In a Claude API stream, the `display` value decides what `thinking_delta` events carry:

| `display` | Content of `thinking_delta` events |
| --- | --- |
| `"summarized"` | The summary text, which on some models arrives after the reasoning ends |
| `"omitted"` | An empty string, in at least one event |
| `"updates"` | Text in progress update blocks, an empty string in reasoning blocks |
| `"titles"` | One thinking title in each event that has text |

For a line showing what Claude is working on, `"titles"` fits: the handler replaces the label whenever an event has text and skips empty ones. Under `"omitted"`, events still arrive, but there is no text to show.